**Who gave the "Code for loved ones" talk at Code w/ Claude in Tokyo, and when was it on the schedule?**

Siyuan Yan (Matt) of Kyushu University was the speaker. The full title on the Code w/ Claude 2026 Tokyo agenda was "Code for loved ones: Building customized software to bypass language barriers with my girlfriend." It was scheduled on the Builder stage from 10:45 to 11:15 Japan Standard Time (JST), among the morning sessions. The Founder stage had a different talk in the same half hour: Wonjin Hur of Myrealtrip on "From Claude prototype to production: How Myrealtrip builds and ships AI workflows."